To tie a new Python commerce agent to a fixed version of Anthropic's reference code, the project either vendors the packages or lists one git requirement each for `commerce-common`, the role's `core` directory and its runtime directory:

```
git+https://github.com/anthropics/commerce-agents@<ref>#subdirectory=<PACKAGE_DIR>
```

Here `<ref>` is the tag or commit recorded for the project. Editable installs are ruled out. Running `pip install -r requirements.txt` in the project's virtualenv from the reference repository's root brings in all seven packages with pinned dependencies. These rules belong to `/scaffold-commerce-agent`, a command of the commerce-builder Claude Code plugin.